Skill updates count as new deployments under enterprise governance for Agent Skills on Claude Platform. The fact that an earlier version passed review earns the revision no shortcut: it needs a full security review of its own. The organization should also run the full evaluation suite, the set of representative queries used to test the Skill, before it promotes the new version to production.